**Can someone show a complete `claude-opus-5-6` call in TypeScript that summarizes a long text and caches it? I keep finding fragments.**

Install the SDK with `npm install @anthropic-ai/sdk`, then:

```typescript
import Anthropic from "@anthropic-ai/sdk";

const client = new Anthropic();

const response = await client.messages.create({
  model: "claude-opus-5-6",
  max_tokens: 16000,
  cache_control: { type: "ephemeral" },
  system: largeDocumentText,
  messages: [{ role: "user", content: "Summarize the key points" }],
});
```

Here `largeDocumentText` is your document as a string, for example 50KB of context, supplied as the system prompt. The user message carries the instruction. The top-level `cache_control` field switches on the Claude API's automatic prompt caching, which caches the last cacheable block of the request. The first run is charged in full, and repeats are cheaper for the cached portion only.